**I pinned our Claude Code marketplace to a commit SHA, so all its plugins are frozen now, right?**

Not all of them. Setting `ref` to a full commit SHA on a `github` or `git` marketplace source (supported in Claude Code v2.1.324 or later) holds the marketplace itself at that commit. Each entry in `marketplace.json` also has a plugin source, which says where Claude Code fetches that plugin. If an entry points at its own remote location, that plugin can still update even though the marketplace is pinned. Pin those entries separately, for example by setting `sha` on a plugin source of type `github`, `url`, or `git-subdir`.